A startup's finance lead is working out what AI-assisted development really costs the company. Her spreadsheet tracks token spend closely, and the CTO keeps asking whether a better model would help. Meanwhile, features come out quickly and then get redone.

The webinar "Plan First, Ship Faster: How CodeRabbit Built Agent Orchestration on Claude" argues that both of them are looking in the wrong place. Its claim is that the biggest cost of AI-assisted development isn't tokens or model quality. It is rework from misaligned intent, where an agent builds something other than what the developer meant. The webinar's page on claude.com grants that AI coding tools helped engineering teams ship faster, then adds that "faster doesn't mean aligned." On that argument, the finance lead's estimate is missing its largest item until it accounts for the redone work. The webinar is available on demand.